A fundraising coordinator at a museum wanted to use Anthropic's AI inside her Microsoft work tools to research donor trends. She searched her own settings without luck and wrote to the IT desk to ask who could turn it on.

The first step belongs to an administrator. To get started with Claude in Microsoft 365 Copilot, an organization's admin enables access to Anthropic models in the Microsoft 365 admin center, as Anthropic explained in its September 24, 2025 announcement. At that launch, Claude in Researcher, Microsoft's reasoning agent, was rolling out through Microsoft's Frontier Program to Microsoft 365 Copilot licensed customers who opted in, with Claude Opus 4.1 as the Anthropic model there. The museum's admin should also know that Anthropic models are hosted outside Microsoft-managed environments and subject to Anthropic's Terms and Conditions.